**Refusing a config change or prompt when a Claude Code mod guard fails**

If a mod's guard breaks before calling `next`, you may want the guarded action refused instead of passed along. The `.catch` pattern used for tool calls carries over, with the refusal key chosen per event. A `config.set` handler answers with `deny`, shown here in JavaScript with `guard` as your hook function:

```javascript
on('config.set', guard).catch(async ($, e, next) => {
  if (next.called) return next(e)
  return { deny: 'the reason' }
})
```

For a submitted prompt, Claude Code's `prompt.submit` event expects `{ drop: 'the reason' }` in that last line.